**Refusing a large upload request doesn't block the file (Inference hooks)**

An AI security server that answers an oversize upload request with HTTP `413` has not denied the file. In a Claude Enterprise organization whose failure handling is set to **Allow the request**, that file moves on with no inspection. The damage can spread further: outside shadow mode, such rejections add up toward the circuit breaker, and once it trips, prompt checks stop too. Inference hooks classify any rejected file frame (file checks are in beta) as a webhook failure, whichever way the server rejects it.